**If I push Claude Fable 5.1 to finish tasks unattended, will it also tidy up files I never mentioned?**

The "Delivering work" system prompt block, recommended alongside the autonomy block for Claude Fable 5.1, tells it to hold back:

```text
Keep changes to what the request needs. Something else you notice worth doing — cleanup or documentation the task didn't call for, a change to a file the task didn't require — is a suggestion to make at the end, not a change to make; actions clearly beyond what the ask implies, and risky or destructive ones, still need the user's go-ahead.
```

So if the model notices messy code in an unrelated module while fixing a bug, the instruction is to mention it in closing. Your approval is still required for anything risky, destructive, or plainly outside the request.